**Could a nasty MCP server hang my client just by sending a giant icon? And am I allowed to cap the size?**

That attack is a recognized risk, and caps are allowed. The Model Context Protocol specification (2026-07-28) requires consumers of icon metadata to be resilient against resource exhaustion attacks. Three causes are named: oversized images, large dimensions, and excessive frames, such as those in a GIF. As a defense, consumers MAY set limits on image size and content size. The limits themselves are optional, while resilience is among the security precautions that icon consumers must take, alongside treating icon bytes as untrusted input.